**Q: Where are math-olympiad's verifier prompts and model settings kept?**

The math-olympiad skill, a competition math solver in Anthropic's claude-plugins-official repository, keeps its supporting material in four reference files:

- `references/verifier_patterns.md` holds the 12 adversarial checks.
- `references/adversarial_prompts.md` holds ready-to-use prompts for the verifiers, the agents that attack a proposed proof.
- `references/presentation_prompts.md` holds the beautification prompts and a LaTeX template, which are loaded when a verified proof is rewritten for presentation.
- `references/model_tier_defaults.md` holds the per-model configuration.

For verifier prompts, open `references/adversarial_prompts.md`. For model settings, open `references/model_tier_defaults.md`, which the skill names as the place for full details behind its summary table for Haiku, Sonnet and Opus.